A Skill reference in a Claude API Messages `container` has three fields, `type`, `skill_id`, and `version`, as in this Python example:

```python
{"type": "anthropic", "skill_id": "pptx", "version": "latest"}
```

The fields stay the same across SDK releases, but the beta Messages type that describes them has a new name from Python SDK 1.2.0, Java SDK 2.59.0, and the other releases that stopped sending `skills-2025-10-02`. The old name, `BetaSkill`, now belongs to the Skill resource. Mirroring the non-beta pair `Skill` and `ContainerSkill`, the reference type is called `BetaContainerSkill`.